# Design note: a human approval queue for workflow run tools

**Problem.** In Claude Managed Agents (beta), a workflow run spreads work over many session threads, and any of them can raise a tool call that a person must approve. People are slow, so the queue has to cope with answers that arrive late.

**Intake.** One connection is enough. Tool calls and confirmation requests from run threads come in on the session's primary stream, and `session_thread_id` identifies the thread. The queue stores that value with the event's `id`.

**Trigger.** An item is queued when its event arrives, not when `session.status_idle` does. The session can remain `running` as long as the run's other threads are busy, so an idle-triggered queue would leave the call unanswered. Delay has a cost: after the server archives a thread, a tool result for its calls has no effect and can return 400.

**Replies.** In the Python SDK, a decision uses the stored ID as `tool_use_id`:

```python
client.beta.sessions.events.send(
    session_id,
    events=[
        {"type": "user.tool_confirmation", "tool_use_id": event.id, "result": "allow"},
    ],
)
```

A custom tool's output passes the ID as `custom_tool_use_id`. Every tool result gets a separate request, because one refused event makes the server refuse everything sent with it.

**Late answers.** The two reply kinds fail differently.

- A late tool result can return 400. The worker then finds the call's thread in the session's thread list. A `terminated` status means that the result came too late, and the worker drops it.
- A late confirmation returns 200. The queue records the item as "decision sent", never as "tool ran", because that 200 doesn't show execution.